# Five misconceptions about `runc` in self-hosted Claude Managed Agents

**"`runc` is one of three equal runtime choices."** It is the fallback. On Kubernetes, Anthropic recommends a sandboxed runtime, gVisor or Kata. `runc`, the standard container runtime, is for nodes that can run neither of them.

**"A container already keeps agents away from the kernel."** That separation is what gVisor and Kata provide: they keep the commands that agents run apart from the node's kernel. Sandboxes under `runc` are ordinary containers and share it. If that kernel has a flaw, an agent can gain control of the node and every pod on it.

**"Any Kubernetes cluster will do."** The cluster has to be outside Google Kubernetes Engine (GKE), and the `platform` setting in the sandbox values file, `cma-values.yaml`, must be `eks`, `aks`, or `generic`.

**"Choosing `runc` waives the cluster requirements."** Only the sandboxed runtime is waived. The rest of the requirements for other clusters remain in force.

**"Switching to gVisor or Kata later protects the sessions we already have."** Earlier sessions are not carried over; they go on running under `runc`. Ending them means archiving them. Because archiving a session deletes its `/workspace` volume, any files that you want to keep should be copied out before you archive.